Reviewing a colleague's webinar client, Rafael wants a checklist of the sound and screen-sharing notifications that the code might have missed. The quick reference table in the Zoom plugin for Claude groups Zoom Video SDK for Web events by category and gives four names in each of the two rows he needs.

Under Audio it lists `current-audio-change`, `host-ask-unmute-audio`, `active-speaker` and `auto-play-audio-failed`. Under Share it lists `active-share-change`, `passively-stop-share`, `share-privilege-change` and `share-content-change`.

Rafael searches the code for a `client.on` call with each name. He finds no handler for `share-content-change`, which fires when the sharer switches windows or tabs, and suggests adding one:

```typescript
client.on('share-content-change', (payload: {
  userId: number;
}) => {});
```

The table is not exhaustive: the reference also documents `share-audio-change`, for example.